**Healthy customers briefly show `on_hold=True`**

*Funny one: our dashboard reads the stored Linked billing token records, and working customers flicker to on hold for a moment. Is something failing?*

That flicker is normal. In the Python refresh sample for Linked billing (Claude Platform OAuth, beta), `on_hold=True` on a `ConnectionTokens` record means that the refresh token might have been used. The sample writes it before the token leaves the process:

```python
held = replace(tokens, on_hold=True, hold_reason="lost")
save_tokens(connection_id, held)
```

A successful refresh then overwrites that record with new tokens. If the process dies mid-refresh, the hold stays, and every later call for that connection raises `RefreshOnHoldError` rather than sending the token a second time, which could end the customer's link. Alert on holds that persist. When a lost answer can't be recovered, link the customer again.